With a demo approaching, Kofi wants quicker replies from Claude Code. He has been in the same conversation all afternoon, and he plans to flip the speed up for the last stretch.

The feature is fast mode, toggled with `/fast`, and timing affects its cost. Fast mode and standard speed keep separate prompt caches, the stores that let the API reuse conversation content it has processed. After Kofi turns fast mode on or off, the next request can't use what the other speed cached.

The first time he turns it on in a conversation, the whole conversation so far is billed as a cache write at fast mode pricing. An afternoon of history makes that charge larger than it needs to be. To keep it small, he should turn fast mode on at the start of a session.